**I added a checker agent after my subagents, and my prompt is basically "does this look right?" How should I word it so the check means something?**

Make it adversarial. The Python orchestration-mode example for the Claude API, which fans work out to parallel subagents and then verifies each result, gives the verifier these instructions, followed by the subtask and the result:

```python
"Adversarially verify the subagent result below: try to REFUTE it. Re-derive the "
"claims yourself with bash rather than trusting the result, and look for evidence "
"that contradicts them. Default to refuted if uncertain. Call report_findings with "
"summary 'refuted: <why>' or 'confirmed: <why>', citing the file:line or command "
"output that decided it.\n\n"
```

`report_findings` is the tool that subagents call to hand back their report. Doubt counts as refutation, and either verdict must name its deciding evidence.